**How do I get self-hosted Claude Managed Agents? I'm new here and can't find anything to switch on.**

Access to self-hosted Claude Managed Agents is by request, and the request goes through your Anthropic account team, so they are the people to contact.

It's worth checking first whether you already belong to a Claude Console organization that has been given access. In that case, sign in to the Claude Console at https://platform.claude.com and switch over to the organization that has access. If you had a documentation page for the self-hosted feature open before switching, reload it afterward.